On a templated PowerPoint slide, the space between the subtitle and the footer is the content area. It is one of four measurements to record during template analysis, along with the place of the title placeholder, the subtitle/description line, and the placeholders where footers or sources show up. That checklist comes from ppt-template-creator, the skill in Anthropic's anthropics/financial-services GitHub repository that converts a user's template into a reusable skill.